# Questions and Answers: What a product-legal Matter Records and Who Reads It

These questions concern the `matter-workspace` skill in the Product Counsel (product-legal) plugin of Anthropic's `claude-for-legal` repository, which keeps each client engagement in a separate workspace identified by a slug.

**What does the intake ask when a matter is created?**
`/product-legal:matter-workspace new <slug>` asks about the parties first: the client (the represented party, or the internal business unit for in-house work) and one or more counterparties. It then collects the matter type, the confidentiality level, key facts in 2–5 sentences, any overrides to the practice playbook that are specific to the matter, and the slugs of related matters.

**How are matters classified?**
Six types are offered: launch, feature review, marketing claim review, risk deep dive, product area (standing) and other.

**Which confidentiality levels exist?**
There are three: standard, heightened and clean-team. Choosing heightened prompts extra care in cross-matter settings.

**Where is the information kept?**
Each matter has a `<slug>/` folder under `~/.claude/plugins/config/claude-for-legal/product-legal/matters/`. The client, counterparty, matter type, key facts and overrides go in `matter.md`. Beside it are `history.md`, a dated log of events, decisions, drafts and reviews, and `notes.md` for free-form working notes. An `outputs/` subfolder for skill outputs is optional.

**Can Claude look at another matter's files?**
The skill instructs Claude never to read across matters unless the practice-level CLAUDE.md, the plugin's practice profile, has `Cross-matter context` set to `on`.

**Are changes written without notice?**
No. Claude is instructed to show the user what changed and get confirmation before writing.